Smart Embed CRM Softphone is the first of the Zoom Phone scenarios in the partner-built Zoom plugin for Claude, found in Anthropic's `knowledge-work-plugins` repository. A softphone is a phone implemented in software. In this pattern, Zoom Phone Smart Embed sits in the sidebar of a CRM (customer relationship management) system and is used both to place calls and to receive them. The integration then logs the call outcomes back into CRM records.